Getting Claude Desktop ready to work with a Blender scene begins in its list of connectors. Searching that list for Blender brings up an entry with an Install button and a note that an add-on is required, meaning a separate installation inside Blender has to follow before the two can communicate. The entry to add is the Blender connector.